**Device policy (MDM) keys for artifact apps in Claude Desktop**

Device policy (MDM) keys for artifact apps (beta) can only turn features off in Claude Desktop. An admin sets a key to `false` on macOS or to DWORD `0` on Windows. One key turns off installed apps, another turns off app permissions together with full access, and a third turns off full access alone. Turning a key off takes up to about five minutes. Turning it back on needs a restart of Claude Desktop.